Speed matters for a drive-through ordering assistant built on Claude, and its developer is filling in the location field for a new Azure vault that will hold the restaurant chain's own encryption key. His first thought is the region nearest head office.

Customer-managed encryption keys (CMEK) let Claude Platform or Claude Enterprise use a key kept in the customer's Azure Key Vault, and two regions are named for the lowest latency: `northcentralus` and `eastus2`. He should create the vault in either one. Location is only part of the choice, because the vault also needs RBAC authorization, purge protection (which can't be turned off once on), and public network access enabled. The strongly recommended 256-bit AES key requires a Premium vault as well.